"Agents and workflows" is the last of the eight topic modules in the Claude Academy course "Claude with Google Cloud's Vertex AI". Three lessons each take one workflow type: parallelization workflows, chaining workflows and routing workflows. The module then covers agents and tools, environment inspection, and workflows versus agents. Its quiz comes just before the course's final assessment.